An Enterprise Frontier Safeguards (EFS, in beta) application should come from the customer-serving organization whenever a company serves customers from a separate one. How the internal organization gets EFS varies by platform. On Claude Platform, it is linked after approval, and until then the Verification Portal (Anthropic's site for applying to programs) should not be opened from it, because that can block the link. On Claude Platform on AWS and Claude Models on Google Cloud (Anthropic managed), the company contacts its account team instead of opening the portal from the internal organization.